# How to Caption a Video with `quickdesign video subtitle`

QuickDesign's command-line tool burns captions into a finished video with one command. These steps follow the quickdesign skill in the anthropics/claude-plugins-community repository.

**1. Run the basic command.** Give it the input file and an output path:

```bash
quickdesign video subtitle ./final.mp4 -o ./final-subbed.mp4 --wait
```

For a local file such as this one, the duration is detected automatically with `ffprobe`. A remote URL gets no such detection, so add `--duration-seconds <n>` yourself.

**2. Set the language if it is not English.** The command assumes `en`. Any other language needs `--language` with a 2-letter or 3-letter ISO code, such as `tr` for Turkish.

**3. Pick a baseline, then adjust it.** A preset is a bundle of style settings chosen with `--style <preset>`. Each explicit flag replaces only its own field:

```bash
quickdesign video subtitle ./final.mp4 \
  --style tiktok \
  --font Poppins \
  --highlight-color cyan \
  --words-per-line 2 \
  -o ./final-custom.mp4 --wait
```

**4. Use the flag that matches the change.**

- Type: `--font` takes any Google Font name, `--font-size` is in pixels, and `--font-weight` is normal, bold or black.
- Color: `--color`, `--highlight-color`, `--stroke-color` and `--background-color`, with `--background-opacity` between 0.0 and 1.0.
- Outline: `--stroke-width`, where 0 removes it.
- Placement: `--position` is top, center or bottom, and a positive `--y-offset` moves text down.
- Motion: `--no-animation` turns off the bounce-in effect.

**5. Decide how much text shows at once.** With `--words-per-line`, a value of 1 produces the single-word TikTok look, 3 produces a phrase, and 8 to 12 produces a full sentence.